**Q: Every serious adverse event is also an unanticipated problem, right? Asking about Anthropic's clinical-trial-protocol skill.**

Not every one. For protocol Section 8.4, the skill in the anthropics/life-sciences repository names two kinds of event that are not unanticipated problems (UPs). The first is an individual serious adverse event (SAE) that is expected and consistent with known risks, of which the skill says "these are just SAEs, not UPs." The second is a protocol deviation that neither increases risk nor affects participant rights. An unanticipated problem has to be unexpected, related or possibly related to the research, and suggestive of greater risk than previously known, so an expected SAE fails the first test.